The body of `POST /v1/user_profiles`, the Claude API request that creates a user profile for an end customer of your product, can carry optional details in `external_user_details` and `metadata`. This example describes an individual with country `ES` on a `pro` plan:

```json
{
  "external_user_details": {
    "entity_type": "individual",
    "country": "ES",
    "reference_id": "user-4821",
    "onboarded_at": "2026-03-15T10:00:00Z",
    "account_status": "active",
    "email_hash": "8fac453d04351152e705c17d1ce2a0f079400e2a0edf662e97d803427fd608c9"
  },
  "metadata": {
    "plan": "pro"
  }
}
```

None of these fields is required.